`last_sync_read_sha` is a field of the `plugin_marketplace` object in the Claude Enterprise Plugins API. It holds the commit that the last synchronization read from the marketplace's repository, for example `9fceb02d0ae598e95dc970b74767f19372d61af8`. That commit is not necessarily the one from which the plugin versions served to members came. For a marketplace that is not synchronized, the field is `null`.